**Is a filter step needed between storage and the next Claude request?**

For `fallback` blocks, the markers left where one model handed a refused request to another, the answer depends on which client sends the conversation. When the SDK's client-side refusal fallback middleware (beta) handles the Create a Message call through the beta namespace, it strips them on the way out and you write no filter for them. Without it, they travel to the Claude API untouched, which makes a `server-side-fallback` beta necessary. The Rust SDK and the `ant` CLI don't have this middleware.